**Building a log line for failed Claude API calls. Which fields from the body are worth recording?**

Record `error.type`, `error.message`, and `request_id`. The Claude API returns every error as JSON, and the top-level `error` object always contains a `type` and a `message`. Alongside it sits `request_id`, an identifier that makes tracking and debugging a particular call easier. A not-found error looks like this:

```json
{
  "type": "error",
  "error": {
    "type": "not_found_error",
    "message": "The requested resource could not be found."
  },
  "request_id": "req_011CSHoEeqs5C35K2UUqR7Fy"
}
```

Note the two fields named `type`. The outer one is `"error"`, while the inner `error.type` tells you the category of failure, so the inner one is what your log needs.